Rosa administers developer laptops for a logistics company. Her team has approved a range of Claude Code releases, and she has been emailing people who run something older or newer, asking them to reinstall. Half of the emails go unread.

Managed settings, the settings that an administrator controls, can enforce the range for her. Claude Code 2.1.163 (June 4, 2026) added two of them: `requiredMinimumVersion` and `requiredMaximumVersion`. Together they define the allowed range of versions. If an installed copy falls outside that range, Claude Code refuses to start and directs the user to an approved version.

Rosa sets the oldest acceptable release in `requiredMinimumVersion` and the newest in `requiredMaximumVersion`. A developer who wants to see where a machine stands can run `claude --version`, which shows the installed version.